**The `claudeOrganization` base URL**

The `claudeOrganization` base URL is the second of two base URLs in Claude Models on Google Cloud (Anthropic managed), and it contains no workspace:

```text
https://claude.googleapis.com/v1/projects/{project}/locations/global/claudeOrganization/invoke
```

Three groups of routes use it: organization-level routes under `/v1/organizations/`, user profile routes under `/v1/user_profiles`, and routes under `/v1/compliance/`. None of them needs a workspace ID. When you leave the base URL unset, the latest version of the SDK client (in beta) decides for each request whether to use this URL or the workspace-scoped one that ends in `/workspaces/{workspace}/invoke`.